A plant manager starting setup has two worries: that Claude will begin reading orders as soon as it tests the ERP link, and that she will be pressed for answers she does not have.

The approval gates of the `onboarding` skill in the Claude for Manufacturing plugin address both. Claude is told never to pull business data during Step 1, the step that asks which systems the plant uses and tests the four supported connectors. Step 2, the bulk document drop, reads only what the user hands over, and it classifies those files before it deep-reads them.

On her second worry, the skill says never to push for a deferred answer, and "I'd have to ask" ends the question. A deferred group goes on the gaps list with the skills it limits named, and the run completes.